An architect at a software vendor gives each customer its own login address under one shared domain, distinguished by the end of the URL. After reading that Claude.ai stopped a lookup involving URL paths, she fears her design can no longer work.

It can, on one condition. A draft deprecation announcement in the anthropics/claude-ai-mcp repository explains that the removal, effective January 8, 2026, concerns MCP (Model Context Protocol) servers that lack Protected Resource Metadata (PRM). If the server implements PRM and returns an `authorization_servers` value with a path, such as `https://auth.example.com/oauth/tenant42`, path-aware discovery "works as expected using the PRM-provided URL." The path now comes from what PRM returns, not from the MCP server's own address. The draft labels this arrangement "recommended," so her step is to implement PRM and list each customer's authorization server, path included, in `authorization_servers`.